The Wyndham Hotels and Resorts plugin for Claude, which lets users plan trips and compare Wyndham hotels in natural conversation, provides four tools. Its Claude marketplace listing names them as follows:

- `price_check`
- `read_guide`
- `render`
- `search`

The listing gives these tool names without further description of each one.